Members of a gym chain use a Claude-based helper to find classes, and the logs show some of them pasting in homework or asking for cover letters. The developer's home-made fix is a growing list of banned words, applied only to incoming messages. The helper is meant to stay a non-promptable offering, with limits that the product enforces.

The guardrail for this on Claude Platform is to screen requests and replies. Use a lightweight model to check what end customers send and also what Claude returns, and decline anything outside the task.

For the gym, that means two checkpoints. The lightweight model looks at a member's message and turns away a homework request, and it looks at Claude's reply and stops one that strays from classes. Anthropic's guidance titled "Mitigate jailbreaks and prompt injections" shows how to check what end customers send.